**Worked example: one session's path through a Claude Agent SDK session store**

A TypeScript service uses the Claude Agent SDK with a `SessionStore` adapter, which mirrors session transcripts to an object store. The Claude Code subprocess writes entries locally, and the SDK forwards them to the adapter's `append()` method.

*A subagent runs.* The session starts fresh on host A and uses a subagent. The SDK mirrors that subagent's transcript with `subpath: "subagents/agent-<id>"` in the key.

*A write is rejected.* The backend refuses one batch, so `append()` rejects. After a short backoff the SDK sends the batch again, and this second attempt succeeds. One more attempt was available, because the limit is three in total.

*A write times out.* A later `append()` call times out. The SDK does not resend this batch, since the original call may still land.

*The session is forked.* The service calls `forkSession({ sessionStore })` to branch the work. The SDK does not copy bytes. It reads the source entries, rewrites every `sessionId` field, remaps message UUIDs, and appends the transformed entries under a new key. A `CopyObject` shortcut would have left the fork referencing the old session ID.

*Cleanup happens.* Host A still holds the fresh session's local transcript under `CLAUDE_CONFIG_DIR`, where the `cleanupPeriodDays` setting sweeps it independently of the store. Host B, running from a matching working directory, resumes the session from the store. That run leaves no local transcript, so only the store's retention governs what it wrote.